**Writing the preflight checks for a fetch tool**

An engineer at a solar-installer quoting service runs Claude on Claude Platform on AWS and is building a tool to pull messages that Anthropic flagged. What should it check before each request?

The tool uses the Safety Cases API, a beta part of the Compliance API. On Claude Platform on AWS and on Claude Models on Google Cloud (Anthropic managed), three limits apply to every message read:

1. One of the organization's Safety Cases, Anthropic's notices of flagged messages, must list the message.
2. The message can't have been sent with a user profile. Use its Transcript file in the workspace's Case bucket, if the workspace has one.
3. The organization can send 40 message reads per minute, and reads over that return a 429 error.

The tool should also leave out the `anthropic-user-profile-id` header, because any read that sends it fails.